The brand-voice-consistency-review skill is included in Brand Tone Skills - Automations.app, a plugin listed in the Claude marketplace. Its listing states that it reviews a batch of copy against approved voice rules, terminology and claims evidence supplied to it. In the course of that review, the skill identifies brand drift, prioritizes concrete revisions and keeps a transparent audit rubric.